Only the menu-planning feature of a restaurant chain's back-office software needs the new model. The shift-note summarizer and the supplier-email drafter share its workspace and call other Claude models. The organization has legacy zero data retention (Legacy ZDR), the new model requires 30-day data retention, and the developer is searching for a per-model switch.

The setting works at workspace level. Calling the model from a workspace with 30-day retention enabled resolves the Claude API's 400 `invalid_request_error` ("In order to access this model, your organization or workspace must have data retention enabled."). It also covers that workspace's requests to every model, so the shift notes and supplier emails would be retained too.

Before enabling it, the developer should list which features send requests from that workspace. Menu planning can be called from a retention-enabled workspace that the other features don't use.